`organization/federated-ci` is an example directory in the `anthropics/terraform-provider-anthropic` repository. It provisions a team on the Claude API: a workspace, a service account holding the developer role in it, a federation issuer and a federation rule. The issuer and rule let the team's GitHub Actions workflows act as that service account without a stored credential. When the resources use the default provider block, as in Anthropic's published adaptation of the example, sign in before applying:

```bash
ant auth login --profile admin --scope org:admin
```